**Q: What does changing effort do to a cached Claude conversation? And is there a way to adjust it without losing the cache?**

Changing `output_config.effort` can invalidate the cached message blocks, and on some models the tools and system caches go with them. Two cases are safe for prompt caching.

First, explicitly setting effort to the model's default value is treated the same as leaving it out. Adding the field with the default value invalidates nothing.

Second, some models support per-message effort. On those, you can carry the effort change in a `role: "system"` message placed inside `messages`, and the cached prefix remains intact. That route only applies to models with per-message effort support, so confirm yours has it before relying on it.